An audiobook publisher's change-request bot receives one identifier per request and shows reviewers a readable name for it. Today it downloads every tool set that Claude has for Slack and filters for the match, which is wasteful when the ID is already in hand.

The identifier begins with `capp_`, so it names a Claude Tag Bundle, a named set of access such as connectors and repositories. The Python SDK reads a single Bundle with `retrieve`, and `display_name` holds its name:

```python
import anthropic

client = anthropic.Anthropic()

bundle = client.beta.organization.claude_tag.bundles.retrieve(
    "capp_011CZkZjLP1cWxj5EtMmdgbq"
)

print(bundle.display_name)
```

Listing is still the way to discover an ID that is unknown. This call only reads, so the Enterprise Admin API key in `ANTHROPIC_API_KEY` needs the `read:claude_tag` scope. The Claude Tag API is a beta available only to Claude Enterprise organizations.